Core Maintainer approval came on 2026-10-11 for the document that sets out how the Model Context Protocol (MCP) project's Governance Working Group operates. The text had first appeared on 2026-05-06, and on 2026-10-08 it was brought into line with the Working Group and Interest Group (WG/IG) model from 2026-09. All three dates were entered in the Changelog of the Governance Working Group charter.